The Admin role in the Claude Console is obtained through the AWS Console when you use Claude Platform on AWS. Go to the **Claude Platform on AWS** service page, select **Admin**, and click **Sign in**. When setting up Enterprise Frontier Safeguards (in beta), do this before following any link to the Claude Console, because a link opens in whichever Anthropic organization the browser is signed in to.